**A usage fix that only partly went out**

Owen, a startup founder who writes his own code, is working with Claude Code in VS Code. After Remote Control connected, this message appeared:

```
The usage fix wasn’t fully sent. Open usage and try again.
```

He isn't sure whether he should simply repeat what he did or change something first.

In the Claude Code VS Code extension, this message has a specific fix when it shows up after Remote Control connected. Owen should disconnect Remote Control first and then try again.

The condition matters: this fix covers the case where the message follows a Remote Control connection. The sequence matters too, with the disconnect coming before the retry. For general trouble with the extension, the first step is to update it in the Extensions view and run **Developer: Reload Window**.